An MCP feature does not count as deprecated for as long as the successor named in its migration path lives solely in `draft`. The successor has to hold the Active state, meaning it belongs to the Current specification revision and has no planned removal, in whichever revision makes the deprecation effective. One revision is allowed to carry both changes, introducing the successor and deprecating the older feature at once. This Model Context Protocol rule on migration targets belongs to SEP-2596, the Specification Feature Lifecycle and Deprecation Policy, created on 2026-04-17 and Final.